The skill directory structure in Anthropic's create-cowork-plugin component schemas (anthropics/knowledge-work-plugins) has four parts. `SKILL.md` holds the core knowledge and is the file marked as required. `references/` holds detailed docs loaded on demand, `examples/` holds working code examples, and `scripts/` holds utility scripts.

```
skill-name/
├── SKILL.md              # Core knowledge (required)
├── references/           # Detailed docs loaded on demand
│   ├── patterns.md
│   └── advanced.md
├── examples/             # Working code examples
│   └── sample-config.json
└── scripts/              # Utility scripts
    └── validate.sh
```